A genealogy site's integration test hangs at the same line every run. It gives the family-tree agent a tiny spending cap, waits for the cap to be hit, asks the agent to stop, and then waits to see that request come back.

The test expects something that Claude Managed Agents does not do. A `user.interrupt` event interrupts the agent while it is running, and the stream normally echoes it. When the session is paused at its budget, the same event has no effect: it is accepted, it is ignored, and it never shows up on the stream. Acceptance of the request is therefore no sign that anything changed.

The developer should split the test in two. One part sends `user.interrupt` during active work and expects the echo. The other confirms the budget pause by reading `stop_reason` on `session.status_idle`.